At a community theater, the fundraising coordinator got one yes about using AI back in the autumn and has treated it as covering everything since. Her director would prefer that every new step, such as linking another tool or handing over a list of patrons, be looked at against the theater's rules on its own.

That habit appears in "Claude for nonprofits in action: AI policy", a tutorial on Claude Academy. The development associate in it asks Claude before she connects tools and before she shares her donor list. Claude does not consult the organization's AI use policy a single time and move on. Each time she asks, it checks the policy and tells her what it says. To work the same way, the coordinator would ask Claude again at every step instead of leaning on the earlier answer.